**A `str_replace_based_edit_tool` call isn't always a replacement**

Despite the words in its name, a call labeled `str_replace_based_edit_tool` may be asking to read a file, list a directory, make a new file or add text at a line. Every operation of the Claude API text editor tool shares that single tool name, which makes the name useless for choosing what to run. A handler looks inside the `tool_use` block's `input` instead. There it finds the target in `path`, and the operation (`view`, `str_replace`, `create` or `insert`) in `command`.